**Decision guide: can Brand Voice discovery run on these connections?**

The discover-brand skill in Tribe AI's Brand Voice plugin for Claude Cowork tells Claude to check which platforms are actually connected before it confirms the scope of a search for brand materials. The check sorts platforms into two classes:

- Document platforms are Notion, Confluence, Google Drive, Box and Microsoft 365 (SharePoint/OneDrive). Brand guidelines, style guides, templates and decks live there.
- Supplementary platforms are Slack, Gong, Granola and Figma. They are valuable for patterns, but brand documents are not stored on them.

Three rules then apply.

**Is the number of connected document platforms zero?** If so, Claude is told to stop. The user is asked to connect at least one of Google Drive, SharePoint, Notion, Confluence or Box before running discovery. The skill reasons that brand guidelines and style guides almost always live on one of these, and that Gong, Granola and Slack transcripts, though valuable supplements, are unlikely to contain formal brand documents.

**Are Google Drive, Microsoft 365 and Box all missing?** The instruction here is to warn and proceed. The warning says that brand documents frequently live on these primary file storage platforms, that results may have significant gaps, and that the user should consider connecting Google Drive or SharePoint.

**Is only one platform connected in total?** Claude is again told to warn and proceed. The message explains that discovery works best with two or more platforms for cross-source validation and that results from a single platform will have lower confidence scores.

Only the first rule halts discovery, and the other two let it continue after the warning.